`user_profile_not_billable` and `linked_organization_spend_limit_reached` are two refusal codes for customer-billed Claude API requests in Linked billing (beta). The first can mean that the customer's organization can't be billed, with missing billing setup as one example. The second has three triggers: the customer's spend through your app hit their cap, their organization hit its own monthly spend limit, or their account has no credit that can pay.